**How an agent reads and writes its memory at runtime**

Ordinary file tools are how a Claude Managed Agents agent works with persistent memory, which means the agent toolset must be present. The agent learns about the mount from a note inserted into its system prompt automatically. Whatever it writes syncs back, so other sessions sharing the same memory store receive the changes. Developers who need the precise location can read `mount_path` on the session's resource. That path is a per-store directory beneath `/mnt/memory/`, built from a slug of the store name, so "Demo Memory" becomes `/mnt/memory/demo-memory/`.